**If each machine row already says `confirmed`, the floor view should still show figures even when the `Confirmed by` line is blank, right?**

That's mistaken. Under the floor layout contract of the claude-for-manufacturing plugin, `Confirmed by` is the header line holding the name or role that the person typed, plus the date, for example:

```
- **Confirmed by:** plant manager, 2026-11-10
```

When that value is absent, `daily-production-report` treats every machine row as `proposed`, whatever the row's own `Status` column says. Since only `confirmed` rows draw figures, the floor view shows outlines only, and it says that the layout needs confirming. The value is never taken from the account, and a layout with no value for it is not saved.